**Q: Updating a Zoom Phone monitoring group is a PUT to the group's URL, correct?**

A: No, the update method is PATCH. The Zoom Phone API addresses a single monitoring group at `/phone/monitoring_groups/{monitoringGroupId}`, and the endpoint inventory in the Zoom plugin of Anthropic's knowledge-work-plugins repository lists three methods there, none of them PUT:

```
GET    /phone/monitoring_groups/{monitoringGroupId}
PATCH  /phone/monitoring_groups/{monitoringGroupId}
DELETE /phone/monitoring_groups/{monitoringGroupId}
```

GET fetches the monitoring group by ID (`getMonitoringGroupById`). PATCH updates the group (`updateMonitoringGroup`). DELETE deletes the group (`deleteMonitoringGroup`). In all three calls, `{monitoringGroupId}` stands for the ID of the group you want to act on.